**A custom tool called `computer`**

Imagine an application that already defines its own tool under the name `computer` and now wants Anthropic's desktop control as well. The two can't share one Claude API request, so the custom tool needs a different name or has to be left out. A leftover `computer_20251124` entry from an older integration is barred in the same way. Both restrictions apply to any request that declares the computer use toolset, `computer_toolset_20260801`.